**Scope of a `managed-settings.json` file**

`managed-settings.json` is a file that an organization can use to configure Claude Code, with settings such as `model` and `availableModels`. Its reach is the device it is on: the file applies only to sessions that run on a device that has it. Local Cowork tasks on that device are included. A session that runs anywhere else is not governed by the file.